An elevator-repair dispatch tool sends part of its Claude traffic on Priority Tier, and operations asks how many tokens that part consumed each day last week. The developer searched the spending report first and came up empty.

In the legacy Usage and Cost API, Priority Tier costs are not available from `/v1/organizations/cost_report`. Consumption is visible in the usage endpoint, where the `service_tier` dimension has a `priority` value. Grouping by that dimension separates it out:

```bash
curl "https://api.anthropic.com/v1/organizations/usage_report/messages?\
starting_at=2025-01-01T00:00:00Z&\
ending_at=2025-01-08T00:00:00Z&\
group_by[]=service_tier&\
bucket_width=1d" \
  -H "anthropic-version: 2026-10-21" \
  -H "x-api-key: $ANTHROPIC_ADMIN_KEY"
```

The `priority` group answers the question, and filtering on the service tier works as well. The result is tokens, not dollars. These endpoints require Admin API credentials and serve Claude Console organizations; new integrations belong on the Usage and Cost Analytics API (beta).